An `inline` federation issuer in Claude Workload Identity Federation (WIF) carries the Kubernetes cluster's keys in its own configuration, which suits issuer URLs that the public internet cannot reach. Get the keys from inside the cluster:

```bash
kubectl get --raw /openid/v1/jwks
```

Copy only what is in the returned `keys` array, leaving out the `{"keys": [...]}` wrapper around it:

```json
{
  "name": "onprem-k8s",
  "issuer_url": "https://kubernetes.default.svc.cluster.local",
  "jwks": {
    "type": "inline",
    "keys": [{ "kty": "RSA", "kid": "...", "n": "...", "e": "AQAB" }]
  }
}
```